Before a faculty meeting, a clinic administrator has to explain what a proposed add-on for Claude actually contains. A general description will not satisfy the committee, which wants named parts.

The marketplace listing for the Legal Clinic plugin has a "What's included" list, and the skills on it include these six:

- `build-guide` helps a supervisor author a practice-area guide.
- `client-comms-log` records communications with a client.
- `client-intake` runs structured intake.
- `client-letter` produces routine correspondence from templates.
- `cold-start-interview` is the professor's one-time clinic setup.
- `customize` changes one part of the clinic profile without repeating that setup.

The administrator can point out that `build-guide` is described as serving the clinic supervisor and `cold-start-interview` as serving the professor, while `client-intake` yields a summary that a student analyzes and a professor reviews.